**Q: What kinds of sensitive data can Fortinet flag in Claude, and does it inspect uploads or only typed prompts?**

Both prompts and uploaded files are covered. Fortinet's data security posture management integration with the Claude Compliance API monitors and analyzes user interactions within Claude Enterprise to detect potential exposure of sensitive data such as PII (personally identifiable information), PHI (protected health information), CHD (cardholder data), and authentication data. It provides visibility, alerting, and auditability for AI usage, helping security teams strengthen governance, compliance, and data protection across enterprise AI workflows.

The Compliance API is what gives security platforms access to Claude data. Your organization's Primary Owner has to enable it for Claude Enterprise; after an access key is created, follow the Fortinet setup guide.